**Prompts for sandboxed Bash commands in Claude Code**

Most sandboxed Bash commands can be approved without any prompt in Claude Code, a behavior called auto-allow. It covers most of these commands, not all of them. An administrator who prefers that sandboxed commands stay subject to permission rules and the permission mode can leave it off in the Bash sandboxing policy. One key selects between the two: `sandbox.autoAllowBashIfSandboxed`, with `true` enabling auto-allow and `false` keeping the rules and mode in charge.